CPR 31.22, as summarized in the `/claim-chart` skill of Anthropic's litigation-legal plugin, applies in England & Wales to documents obtained through disclosure. The skill says these documents are subject to the implied undertaking: they may be used only for the purpose of the proceedings in which they were disclosed. It lists three exceptions, which are court permission, consent of the disclosing party, and the document having been read in open court. According to the skill, using them without permission for a different matter, a different claim, or a commercial purpose is a contempt.